Just one of the 13 Federation endpoints in the Claude API uses the DELETE method, and its job is to take a workspace off a federation rule. The request goes to `/v1/organizations/federation_rules/{federation_rule_id}/workspaces/{workspace_id}`, naming the rule first and then the workspace, and it must carry an OAuth access token scoped `org:admin` rather than an Admin API key. The beta organization reference calls it Remove Federation Rule Workspace.